**Questions operators ask about proxies and gateways before a self-hosted Claude Managed Agents upgrade**

*Our server talks to the model provider through a gateway. Does that add upgrade work?*
It does if you are coming from release 0.16.0 or earlier. The condition covers any proxy, firewall, or model gateway that handles traffic to or from your server.

*When should we do that work, and which files do we edit?*
Do it while the old release is still running, and change settings only in the new release's files. That rule holds unless a particular procedure says otherwise.

*Our proxy filters requests to the Claude API. What must it let through?*
For upgrades from 0.16.0 or earlier, it has to allow the `anthropic-beta` header and the `thinking.block_binding` field. Model calls from the new release can fail if it doesn't.

*What if the proxy can't be changed to allow them?*
Turn off earlier thinking instead.

*Our `anthropic-messages` model gateway rejects streamed requests. Is there a setting for that?*
Set `inference.gateway.streaming` to `false`. Left alone, a gateway that rejects streaming can make the new release's model calls fail after an upgrade from 0.16.0 or earlier.

*We export traces. Will the gateway see new headers?*
Release 0.20.0 differs from 0.18.0 here. With trace export in use, the 0.20.0 server passes along a caller's `tracestate` header in addition to `traceparent`. If a model gateway or an MCP server rejects headers that it doesn't recognize, allow `tracestate` on it.